**CLAUDE.md is a set-it-and-forget-it thing, isn't it?**

Not in Anthropic's view. Its November 25, 2025 guide to CLAUDE.md, the file that gives Claude Code project-specific context, says to treat customization "as an ongoing practice rather than a one-time setup task." Three reasons are given: projects change, teams learn better patterns, and new tools enter the workflow. The guide says a well-maintained CLAUDE.md evolves with the codebase, and that doing so continuously reduces the friction of working with AI assistance on complex software.